An Owner revoking a mystery certificate authority (CA) doesn't necessarily close the matter on an MCP tunnel in Claude Enterprise. When a CA appears under **Certificates** on the tunnel's page and no one knows where it came from, the first question is whether it's an older CA that some install continues to serve. You answer that with an Owner through the steps to revoke an unused certificate. A CA with no explanation after those steps, revoked or not, also calls for the procedure named respond to a compromised MCP tunnel.